In-house users of Anthropic's employment-legal plugin normally see no question about matters, because matter workspaces, which keep context and outputs per matter, are off for them by default and practice-level context applies. Where they are on but no matter is active, Claude asks: "Which matter is this for? Run `/employment-legal:matter-workspace switch <slug>` or say `practice-level`." The setting is read from `## Matter workspaces` in the practice-level CLAUDE.md, a check written into the `handbook-updates` skill.